# How to take part in the MCP Governance Working Group and become a member

The Governance Working Group (WG) maintains governance documentation for the Model Context Protocol (MCP) project. These steps lead from first contact to WG Member status.

1. **Ask questions in the right place.** The WG holds no office hours of its own. Bring open questions to the `#governance-wg` channel on Discord or to the project-wide Core Maintainer office hours. Do not start a thread in the specification repository's GitHub Discussions, which are reserved for meeting notes. The group's category there, `Meeting Notes - Governance WG`, is to be created during charter setup.

2. **Attend the working session.** It runs monthly for 60 minutes and covers doc work, member coordination and scheduled deliberation. When agenda items are known, Leads post them in `#governance-wg` at least 48 hours beforehand. Invites come from a project account, which lets any attendee start and record the session.

3. **Contribute over time.** Membership calls for sustained participation over 3 months and meaningful contributions. For this group, that means drafting governance docs, reviewing, or facilitating discussion.

4. **Get nominated.** An existing WG Member or Lead makes the nomination. It succeeds if no Lead, Core Maintainer or Lead Maintainer objects within 7 days.

5. **Know how drafts reach the repository.** Only members of the `modelcontextprotocol` GitHub organization can create pull requests on the specification repository, and WG membership is a separate status. A WG Member outside the organization writes the change in a fork or a WG-owned repository. An organization member in the WG then opens the pull request and names the author.